The AI security server is the part of Inference hooks that a Claude Enterprise organization brings itself. It is an HTTPS service, run either by the organization or by its security vendor, and its job is to evaluate each governed request and answer with an allow or deny verdict. Developers build it. Security and compliance teams are the people who use Inference hooks to enforce data policies inline, before the model runs.